A 403 response carrying `api_key_sensitive_actions_disabled` in `error.details.error_code` means an API key was sent to a Claude Admin API endpoint that counts as sensitive, for example `POST /v1/organizations/compliance_settings`. Claude Console organizations reject API keys of all types for such requests by default. The fix is to unset `ANTHROPIC_API_KEY`, since the SDK and the `ant` CLI send the key when both credentials are set, and to authenticate with the intended credential, an access token that has the `org:admin` scope.